**One server URL, one credential per session**

Only one credential per server URL is used by a Claude Managed Agents session, and that shapes how to serve two accounts behind a shared MCP address. Choose the account at session creation by referencing its vault and leaving the other out. For this to work, `acme-prod` and `acme-sandbox` need separate vaults, created in Python like so:

```python
prod = client.beta.vaults.create(display_name="Prod accounts")
sandbox = client.beta.vaults.create(display_name="Sandbox accounts")
```

Each vault then holds a `wag` credential (workload authorization grant, beta) whose `aud_tenant` names its account.